Deleted is the state of a Claude customer-managed encryption key (CMEK) in which Anthropic can't recover the data that the key protects. A key can enter it from In use or from Unavailable. Three actions in the customer's key management service (KMS) carry this consequence: deleting the key, scheduling it for deletion, and destroying its key material. Anthropic can't undo any of them, because it keeps no copy of the key.